**Q: I've built a few SDK integrations before. For Zoom's Meeting SDK, how should the generated signature be handled: where is it created, and how long should it live?**

Create it on the server and keep its lifetime short. The Meeting SDK environment-variables reference in the Zoom plugin for Claude, from Anthropic's knowledge-work-plugins repository, calls the generated signature `MEETING_SDK_JWT` and gives this instruction: "Generate server-side and keep short-lived."

The reference classes `MEETING_SDK_JWT` as a runtime-only value, listed apart from the six standard `.env` keys. Among those keys, `ZOOM_SDK_KEY` is the signature issuer identity and `ZOOM_SDK_SECRET` is the signature generation secret. The secret must never be exposed in frontend or mobile clients.